**How do I add text to another mod's model request in Claude Code without wrecking its prompt caching?**

Append it. In a hook on the `model.complete` event, call `next` with a copy of the event that has a new `prompt` or `system`, and place your text at the end so the caller's cache breakpoints are kept. For a request with a text `prompt` and no `tools` or `from` option, where `e.prompt` is always a string, the hook looks like this:

```javascript
on('model.complete', async ($, e, next) => {
  return next({ ...e, prompt: e.prompt + NOTE })
})
```

`NOTE` is a string of your own. Prepending is the mistake to avoid: when a mod rewrites the start of the text, Claude Code sends it without breakpoints, and the caller's request isn't cached.